**The noise floor and change size**

An eval's noise floor is the range within which a score difference can't be told apart from chance. It sets a lower bound on worthwhile changes when hill-climbing a Claude-powered app through repeated eval rounds. A change whose best-case gain sits inside the noise floor ends up kept or reverted largely by chance. A string of such changes spends full eval passes and teaches nothing.